A journalist fact-checking a feature on the Model Context Protocol (MCP) needs the names of the people placed at the head of the project when it first adopted formal rules.

SEP-932, the Specification Enhancement Proposal on MCP governance created on 2025-07-08, named two Lead Maintainers: Justin Spahr-Summers and David Soria Parra. Lead Maintainer was the highest of four levels, with the ability to veto any decision, appoint or remove Core Maintainers, and hold admin access to all infrastructure. David Soria Parra was also the author of SEP-932.

The sentence should be written in the past tense with the date attached, for example: "SEP-932, created on 2025-07-08, named Justin Spahr-Summers and David Soria Parra as Lead Maintainers." SEP-932 is Final and preserved as a historical record that does not reflect later changes, so it cannot confirm who holds the role today.